**Questions and answers on the hello command in the minimal Claude Code plugin example**

The plugin-structure skill of the plugin-dev plugin, in the anthropics/claude-plugins-official repository, includes a single-command sample plugin named hello-world in the file minimal-plugin.md.

*What form does a command take?*
In this example a command is a markdown file kept in the plugin's `commands/` directory. Frontmatter, the block between two `---` lines at the top, supplies `name` and `description`, and the markdown below it holds the instructions. The frontmatter of `commands/hello.md` is:

```markdown
---
name: hello
description: Prints a friendly greeting message
---
```

*What do the instructions ask for?*
They tell Claude to output a fixed greeting, which begins "Hello! This is a simple command from the hello-world plugin." They also ask for the current timestamp.

*Why is a timestamp included?*
Its stated purpose is to show that the command executed successfully.

*How does a user run the command?*
Once the plugin is installed, the user starts `claude` and enters `/hello`.

*Who is a one-command plugin for?*
The skill recommends the pattern for people learning plugin development, and also for quick prototypes, single-purpose utilities and internal team tools that have one specific function.

*How is a second command added?*
The author creates another `.md` file in `commands/`.

*What else can be added later?*
The example lists three further extensions. The manifest, `plugin.json`, can be updated with version, description and author metadata. Agent definitions go in a new `agents/` directory. Event handling is added by creating `hooks/hooks.json`.